The Video SDK Linux 5-Minute Preflight Runbook, part of the partner-built Zoom plugin in Anthropic's knowledge-work-plugins repository, is organized as eight numbered steps:

1. Confirm the integration surface.
2. Confirm the required credentials.
3. Confirm the lifecycle order.
4. Confirm event/state handling.
5. Confirm cleanup and upgrade posture.
6. Run quick probes.
7. Use the fast decision tree.
8. Consult the source checkpoints.

The source checkpoints are pointers to Zoom's official docs and to raw docs in the repo.